# Comparing the npm and Python lockfile rules of the Claude plugin directory

Organizations with Verified status can have a directory plugin run packages from npm or PyPI. A lockfile in the root of the plugin folder pins those packages, and each ecosystem has its own rules.

| Topic | npm | Python (`uv run`) |
| - | - | - |
| Project file | `package.json` lists the package at the exact version under `dependencies` only | `pyproject.toml` |
| Kept out of it | `overrides`, `resolutions` | `[build-system]` and `[tool]` tables, the `dynamic` field, URL or path dependencies |
| Lockfile | `package-lock.json`, version 2 or 3, matching `package.json`, under 2 MiB, no Git conflict marks | `uv.lock` |
| Package origin | Public npm registry, one sha512 hash each, development packages too | A PyPI wheel for each package |
| Not allowed alongside | A second lockfile, `workspaces`, `bundleDependencies`, `node_modules`, settings files such as `.npmrc` | Other package files such as `.python-version`, `.venv`, `requirements.txt`, `setup.py`, a `Dockerfile` |

On the Python side, the script itself carries no `# /// script` block. On the npm side, a `package.json` that merely shares the package's name doesn't satisfy the `dependencies` rule.

The npm form also looks at individual lockfile entries. One with `bundleDependencies` or `hasShrinkwrap` marks a package that bundles others or brings its own lockfile, and neither is permitted; choose a version without them or ship the code. Packages with install scripts are disallowed apart from six, at these stable versions or later and with their optional packages locked: `sharp` 0.33.5, `protobufjs` 7.2.5, `fsevents` 2.3.2, `esbuild` 0.18.20, `core-js-pure` 3.26.0 and `core-js` 2.6.12.